Monthly or annual billing is the choice offered in Claude for Android once a user has tapped "Upgrade" on the "Want more Claude?" card in Settings and then tapped "Pro." This step belongs to that route; a user who sees a "Claude Pro" card instead skips it. With a billing period selected for Claude Pro, the user continues by tapping "Get Pro plan."